**We've run plenty of tests in Google Ads. Will the Automations.app plugin for Claude only help set one up, or can it also help us read the results?**

Both. The Google Ads Optimizer plugin by Automations.app, listed in the Claude marketplace, has a skill called google-ads-experiments that can either design a Google Ads experiment or interpret one. Its scope includes four named elements: the test split, the decision threshold, guardrails and conversion lag. A team planning a new test would use the skill for design, while a team with an existing experiment would use it for interpretation.